A chaining workflow keeps Claude focused on one aspect of the overall task, and this is one of the pattern's key benefits. Chaining splits a large task into smaller, sequential subtasks sent as separate requests. In a tool that makes short social media videos, the research request asks Claude only to research the topic, while a later request asks only for the script.